Picture an administrator who opens an old research preview tunnel in claude.ai and finds no **Beta** badge and no **Beta token** on its page. Those missing markers mean that the Claude Enterprise organization hasn't been given access to MCP tunnels. Earlier participation in the research preview doesn't count, since that access isn't transferred. The next move is a request to the Anthropic account team for access to MCP tunnels, made before any migration steps begin.